Every morning a landscaping firm needs the status of its tree-removal permits, which the city shows only on a website with a search form and several result pages. The firm's developer wrote a scraper tied to exact page elements, and it breaks whenever the layout shifts.

The browser use tool, used with the Claude Messages API, matches this chore. It lets Claude navigate webpages, read what they contain and interact with them, which covers opening the portal, filling in a permit number and reading the result.

The browser itself is the developer's responsibility: Claude works in a browser that the firm runs, so the plan has to include operating one. Two neighboring features suit other cases. If the city offered an API, tool use would let Claude call it. If the records lived in a desktop program, the computer use tool would be the fit.